An amateur observatory runs a night-log summarizer on the computer beside its telescope. SPIRE Agent is installed there, but every registration example the volunteer has found mentions namespaces and service accounts, and this machine has neither.

Those selectors are for Kubernetes pods. To call the Claude API through Workload Identity Federation, a workload outside Kubernetes still needs a SPIRE registration entry mapping it to a SPIFFE ID (its identity URI), and that entry uses host-level selectors. If the summarizer runs as Unix user 1000, the selector is `unix:uid:1000`.

The volunteer might prefer to select by path. `unix:path` is available, with one condition: the agent's unix workload attestor configuration must set

```text
discover_workload_path = true
```

The resulting SPIFFE ID goes into the `subject_prefix` of the Anthropic federation rule.